Planning a first event, joining a private Slack and signing the Ambassador Agreement come at the end of a process that opens with an application. In it, candidates describe their background, their experience and their reasons for wanting to build a local Claude Community. Every application is reviewed by Anthropic, and qualified candidates are invited to a short screening call. This is how a person joins Anthropic's Claude Community Ambassadors program.